**The frontier tier in a Claude cost-reduction search**

The frontier tier is the Claude model tier above the default top row of the model × effort grid, where such a tier exists. It sits outside the grid as an extension and serves as a quality probe, not a cost candidate. It has repeatedly priced above the top row's medium-effort cell, and in one measured migration it cost about 7× the eventual winner. A cost-plausibility screen, which projects a tier's low-effort cost, decides this placement for each workload.